**Q: `"updates"` vs `"summarized"` for thinking display on Sonnet 5.6: what's the difference, and does either need a beta?**

They differ in how much they return, and only one lists a beta requirement. Both are values of `display` in the thinking configuration of a Claude Sonnet 5.6 request.

* `"updates"` returns just a summary of each progress update, meaning what the model writes between tool calls. It requires the `thinking-display-updates-2026-08-18` beta header.
* `"summarized"` returns summaries of the reasoning together with the progress updates.

`"summarized"` is the default on Claude Sonnet 4.6, Sonnet 4.5, Sonnet 4 and Haiku 4.5, so code from those models may rely on it without ever setting it. Claude Sonnet 5.6 returns `thinking` blocks without text by default, so there you have to request either value explicitly.